Can tagged builds go straight from CI into an existing plugin? A developer at an insurance brokerage asks this about a quote-comparison plugin that reaches members through a marketplace synchronized from a Git repository.

Not while it lives there. The Plugins API lets a release pipeline upload each build and decide when it is served, under these conditions:

- The plugin is owned by the organization.
- It sits in a `manual` marketplace. A marketplace synchronized from Git accepts no uploads.
- The pipeline's Enterprise Admin API key has both `read:plugins` and `write:plugins`. The first covers `GET` calls such as checking a scan; the second covers `POST` calls such as uploading and promoting.

The API serves Claude Enterprise organizations only, not Claude Console organizations or those with HIPAA readiness enabled. To find eligible marketplaces:

```
GET /v1/organizations/plugin_marketplaces?owner_type=organization&source=manual
```